**Q: I tried lowering an organization's seat count in the Claude for government tenant admin portal, expecting it to bump the extra users off. The save failed instead. Why?**

Lowering the number doesn't unseat anyone. On the **Seats** page, a save is refused if it would take a seat tier below the number of people currently seated on that tier in that organization. If 25 people sit on the tier, for instance, setting it to 20 fails. The fix has an order to it. First ask the organization's owners to unassign people from that tier. Once few enough people remain on it, return to the **Seats** page, enter the lower allocation, and click the organization's **Save**.